**On by default: threads under the tool runner**

Nothing has to be switched on for the SDK's beta tool runner to send its Claude API requests through a message thread (beta), the short-lived server-side copy of a conversation. That is its default. A developer who wants ordinary requests without `thread` says so at the moment the runner is created. In TypeScript that means `toolRunner({ ..., thread: false })`, in C# `ToolRunner(parameters, tools, thread: false)`, in Python `tool_runner(..., thread=False)`, and in Go `BetaToolRunnerParams{DisableThread: true}`.